**A teammate told me `"drop_block"` is a free fix for Claude's "bound to a different conversation" errors. True?**

Only partly. That 400 error means a thinking block failed the prefix check: on models with preserved thinking, such as Claude Opus 5.6, `system`, `tools`, or an earlier message changed after Claude produced the block. With the beta header `thinking-binding-controls-2026-08-01` and `thinking.block_binding.prefix_mismatch_behavior` set to `"drop_block"`, the Claude API removes the invalid blocks and the request succeeds. You aren't billed for the dropped blocks themselves, yet dropping them can still cost more. Use it to recover a conversation after a 400 error, on that conversation's later requests, and don't apply it to all conversations to hide errors.